**Decision guide: can Claude use Cowork's built-in browser in a given setup?**

The built-in browser is a browser that Claude operates within Claude Cowork. Whether it can be used depends on the plan, the operating system, and the device the user is working from. The answers below reflect Anthropic's announcement of August 26, 2026.

**Which plan is the user on?**
- Pro, Max, Ultra, or Team: Anthropic said the browser was rolling out to these plans over the week following the announcement.
- Enterprise: it was available from August 26, 2026, the day admins could start enabling it for their organization. The place to manage it is Organization settings → Cowork → Built-in browser.

**Which operating system runs the desktop app?**
The rollout to Pro, Max, Ultra, and Team covered the Claude desktop app on macOS, Windows, and Linux (in beta).

**Where is the user working from?**
- In the desktop app: this is where the built-in browser lives.
- On the web or a phone, with the desktop app open and online: Claude can still drive the built-in browser.
- On the web or a phone, with the desktop app closed or offline: the condition for driving it remotely is not met.
- On the web without the desktop app: Claude in Chrome, the extension that gives Claude access to the user's own browser, remains the way to give Claude a browser.